**PR Steward's Off and Only when tagged options**

**Off** and **Only when tagged** are two options under **PR Steward** in **Settings > Code** on claude.ai. PR Steward is the Claude Code agent that works on GitHub pull requests you open. With **Off**, it starts on your pull requests only when you yourself add the `claude-pr-steward-watching` label or comment `@claude steward`. With **Only when tagged**, those same two actions start it, and they can come from you or from a teammate with write access.